**Four mistaken beliefs about Claude Platform's file, skill and memory endpoints**

**"Anything I use alongside Claude Managed Agents needs a beta header."** Managed Agents endpoints do require `anthropic-beta`: most use `managed-agents-2026-04-01`, and memory store endpoints use `agent-memory-2026-07-22` instead. The Files API at `/v1/files` and the Skills API at `/v1/skills` are different. Both are out of beta, and requests to them work without that header.

**"`retrieve_metadata` gives me the file."** This SDK method of the Files API maps to GetFile, `GET /v1/files/{file_id}`, and what it returns is information about the file. Obtaining the content takes another operation, DownloadFile, at `/v1/files/{file_id}/content`.

**"A `memver_...` ID names a memory."** In a Managed Agents memory store, which is persistent memory shared across sessions in a workspace, a memory is a text document with a `mem_...` ID. The `memver_` prefix belongs to a memory version: a fixed snapshot recorded each time a memory is mutated. Developers consult these snapshots to audit what changed and to roll a change back.

**"Immutable means a snapshot's text can never be removed."** RedactMemoryVersion is the exception:

```
POST /v1/memory_stores/{memory_store_id}/memory_versions/{version_id}/redact
```

The call clears four fields on the version: `content`, `content_sha256`, `content_size_bytes` and `path`. The actor and the timestamps are preserved, so the record of who made the change and when it happened stays in the history. Because `path` is cleared together with the text, a redacted version no longer shows where in the store the memory was located.